Clean numbers on the Claude Enterprise Inference hooks settings page aren't proof that your AI security server works, since unreadable counters display as no errors and zero failures. With that limit in mind, five readings are available. The endpoint's state (Healthy, Tripped, Not enforcing, or Not configured until one is saved) is **Endpoint status**. The 2-minute failure average is **Failures per minute**. The share of verdicts that deny, visible while rollout is under 100 percent, is **Block rate**. The last trip time is **Circuit breaker tripped**, and individual failures are in **Recent errors**.